Thinking blocks, the content blocks that hold a model's reasoning, carry forward from Claude Opus 4.8 to Claude Fable 5.2. When a Messages API conversation contains earlier turns from `claude-opus-4-8` and the next request names `claude-fable-5-2`, the newer model reads those blocks and keeps that reasoning. Claude Opus 4.8 has thinking off unless a request asks for it, so this applies to turns where thinking was requested.